An engineering manager has seen two Claude Code sessions work side by side without trouble. His backlog has four independent items, and he wonders whether the setup stops being workable beyond a pair.

Running Claude Code in Git worktrees scales to as many parallel instances as he can manage. A worktree is a complete copy of a Git-managed project in a separate directory, on its own branch, so each added instance works in isolation. For his backlog, he opens four VS Code windows, one per worktree, and gives each Claude Code instance a task:

- Update document tests
- Add logging
- Add note-taking tools
- Add a subtract tool

All four proceed simultaneously instead of sequentially. As each feature is completed, he commits the work and merges its branch back into the main branch.